Code Review, the Claude Code feature that reviews pull requests, was improved in three ways for its general availability on October 15, 2026, according to Anthropic. The company said it made the feature faster, better at finding the bugs that matter, and easier to tune to each repository. Anthropic set these changes against a problem it described: coding agents keep increasing the pace at which teams write code, and the review bottleneck has not eased.